**I'm new to TRES. How does the invoice/bill matching skill know my accounting system is hooked up, and how does it find a transaction from a hash I paste in?**

The `tres-invoice-bill-matching` skill in the TRES Finance plugin for Claude Code uses a separate TRES query for each job. To check that an ERP (Xero, QuickBooks Online or NetSuite) is connected, it runs the `integration` query and filters on `isErp=true`. The query it runs in Step 1 is:

```graphql
query { integration(first: 50) { results { id integratedApp isErp connectionStatus companyName } } }
```

That check happens once per session. To fetch a blockchain transaction by its hash, the skill uses the `transaction(identifier:)` query. Both operations only read data, which fits the skill's rule to read current state before writing anything.